**Encryption keys** is the section of the Claude Console's Data retention page, with **Organization** selected, where you register a customer-managed key with Anthropic for the beta Enterprise Frontier Safeguards on Claude Models on Google Cloud (Anthropic managed). Create the key in Google Cloud KMS first. Registration comes before attachment: you pick the key for a workspace later, under **Encryption key**, and attaching it is permanent. Don't reuse the bucket's own key, which you create together with the bucket.